**What's the retention period for logs, traces and metrics in self-hosted Claude Managed Agents? Which server setting controls it?**

Your own observability systems decide that period. The self-hosted Claude Managed Agents server keeps no log files, and it stores neither traces nor metrics, so it holds no copy of them to expire.

How long this data lasts depends on three systems that you operate: the log pipeline that gathers the server's log, the collector that receives its telemetry, and the tracing backend. To keep logs longer or drop traces sooner, change the retention in whichever of those systems holds the data.